**Someone on my team said Shopify spent most of a year preparing for Black Friday and had agents pitching in. Is that accurate, and what did the agents actually do?**

That matches the claude.com listing for the December 3, 2026 webinar "Engineers, agents, and Black Friday: what Shopify learned at peak." According to that listing, Shopify's engineers spent nine months getting the platform ready for Black Friday. They had help from their own agents, and two jobs are named for those agents: reviewing deploys and suggesting load tests. Farhan Thawar, VP and Head of Engineering at Shopify, is the speaker, and one of the webinar's listed topics is where agents earned their place in peak preparation.